The text a Voyage AI model actually embeds can be longer than the text the developer sent. A passage such as "Rivers provide water, irrigation, and habitat for aquatic species, vital for ecosystems." may be turned into a vector as "Represent the document for retrieval: Rivers provide water, irrigation, and habitat for aquatic species, vital for ecosystems." That prefix appears when the request marks the passage with `input_type="document"`. A search question gets a different one, `"Represent the query for retrieving supporting documents: "`, which is triggered by `input_type="query"`.